**My InstructionsLoaded script for Claude Code expects `globs` in every event and breaks when it's missing. Shouldn't all the fields always be there?**

Three of the fields depend on the kind of load, which the `load_reason` field reports. `globs` holds the path glob patterns from the file's `paths:` frontmatter, if any, and is present only for `path_glob_match` loads. `trigger_file_path` is the path to the file whose access triggered the load, and it comes with lazy loads. `parent_file_path` is the path to the parent instruction file that included this one, and it comes with `include` loads. A `session_start` load therefore has no `globs`. Have the script check `load_reason`, or test that a field exists, before reading it.